A database engineer is designing tables to store per-person token counts from Claude for Government and needs to know which columns to create.

A row from the `/usage` path of the Analytics API (beta) has `starting_at`, `ending_at`, `group`, and a `usage` object shaped like this:

```json
"usage": {
  "uncached_input_tokens": 297877,
  "cache_creation": {
    "ephemeral_1h_input_tokens": 0,
    "ephemeral_5m_input_tokens": 458327
  },
  "cache_read_input_tokens": 5718706,
  "output_tokens": 166493,
  "total_tokens": 6641403,
  "server_tool_use": {
    "web_search_requests": 0
  },
  "requests": 124
}
```

`cache_creation` counts input tokens written to the prompt cache, split into 1-hour and 5-minute writes. `total_tokens` is input and output together, including cache writes and reads.

For per-person rows she adds `group_by[]=actor`. Then `group.actor` holds `type` (`user_actor`), `user_id`, `name`, `email_address`, and `deleted`. After a member moves to another organization, `name` and `email_address` are `null`, while `user_id` stays.